Send, a plugin that publishes HTML created in Claude as a sharable link, has a Claude marketplace listing that names seven groups of intended users. They are sales and sales engineers, founders, consultants, agencies, educators, real estate professionals and creators. For each group, the listing gives examples of work it could produce with Send.